# Claude Design Moves Into Claude

Claude Design, Anthropic's tool for making designs, design systems, and slide decks, began on a standalone site at claude.ai/design. It now lives inside Claude and is offered on six plans: Free, Pro, Max, Ultra, Team, and Enterprise.

The standalone site has a fixed end date of December 14, 2026. People can keep opening and using it until that day, and any project worth keeping should be moved to Claude or downloaded before then.

Inside Claude, the unit of design work is the artifact. Starting a new design, design system, or slide deck in Claude produces an artifact, and a project brought over from the standalone site turns into one when it moves.

During the transition the two places coexist. A project that has not been moved stays in the standalone version and keeps working there until the site closes. The Artifacts page in Claude also lists these unmoved projects, up to 300 of a person's most recent ones. Selecting one opens it in the standalone version, so seeing a project on that page does not mean that it has moved.

One kind of material cannot make the trip at all. Chats and comments from standalone Claude Design have no way to move to Claude. They remain in the standalone version and are deleted some time after the site closes on December 14, 2026. A designer who relies on feedback left in comments should read through it while the standalone version is still open.